**Q: I've used memory tools before, so the saving and retrieving parts of the CoSens plugin make sense to me. My reading is that Recipes come in through the workflow skill, ahead of a task. Have I understood it?**

Yes. In the CoSens plugin for Claude, the workflow skill tells Claude to use the CoSens RSI tools for two things: reusing Recipes before a task, and learning reusable methods. The plugin's Claude marketplace listing describes Recipes as learned from completed work, and its summary line calls the plugin "CoSens Memory and RSI". Workflow is one of four CoSens skills, next to document, recall and remember, which cover uploading, retrieving and saving context.